# Pre-Launch Checklist: A Claude Support Chat on Microsoft Foundry

This checklist is for a team releasing a customer chat that answers in Spanish, Simplified Chinese and Arabic, with Claude Sonnet 5.6 on Microsoft Foundry.

**1. Confirm the API.** The integration should use the Messages API. On Foundry it is the only API listed for multilingual support (Claude's handling of input and output in many languages), and it has that support for all Claude models.

**2. Keep it to one chatbot.** All three customer groups can share the same bot, since one Claude support chatbot is able to serve people in many languages.

**3. Name the language explicitly.** Put the target language in the system prompt, the most reliable place for it, because the instruction then stays stable on every turn. If users select their own language, insert the selection into that prompt.

**4. Polish the prompt with general techniques.** Ordinary prompt engineering practice improves multilingual output as well. Alongside it, follow the language-specific habits:
- State both the input and output languages you want.
- Send Arabic and Chinese text in native script, not transliteration.
- Account for cultural and regional context, which often matters beyond pure translation.

**5. Write down what success means.** Set the success criteria before testing begins.

**6. Evaluate every supported language.** Build evaluations with general methods and run them for Spanish, Simplified Chinese and Arabic individually. Performance varies by language, so a good Spanish result does not replace a measurement of Arabic output quality.